**Doesn't the resumption token already remember which container my turn was using?**

Don't rely on the token for that. In a Claude API turn that uses Resumable Messages (beta), the container ID is something you send yourself. Once any response of the turn has returned a `container` object, every request that resumes the turn has to include the container ID.

The ID to send is the latest one. Track it per turn: whenever a response returns a `container` object, overwrite the stored ID, then send that value along with the token on the next resuming request. The rule still applies when the response you're resuming from wasn't the one that returned the object.